**Sticky routing is best effort**

Sticky routing, which directs later requests to the fallback model that answered earlier under server-side fallback (beta), carries no guarantee. The Claude API can run the requested model again at any time, so application code has to handle an answer from either one. For streaming requests, the routing takes effect before the stream opens. As a result, the `message_start` event on a sticky-routed turn names the fallback model.